During a vendor contract audit, a procurement manager reads down the termination column and finds two labels where he expected answers. One supplier's row says `not_present` and another's says `unclear`. He wonders whether both simply mean "nothing found."

They mean different things in the tabular-review skill of the corporate-legal plugin, from Anthropic's claude-for-legal repository. `not_present` says the document was read and the clause is not there, and the skill reserves it for cases where Claude is confident the subject matter isn't addressed. `unclear` says something is there but can't be classified confidently, as with ambiguous drafting, a partial clause or conflicting provisions. So the first supplier's contract appears silent on termination, while the second has language on it that resists a confident reading. Both remain leads that need verification, as every cell from this skill does.